**Q: We run three plants with similar shifts. I'm hoping Claude for Manufacturing doesn't make me sit through the whole setup interview three times?**

It isn't designed to. Step 6 of the plugin's `onboarding` skill confirms whether you have one plant or several. Four groups of settings are site-scoped: time, vocabulary, capability and machining data. The skill tells Claude to ask about those for each site and to offer inheritance rather than repeating the interview, so shared answers need not be given again for every plant. The exact inheritance rule is written in the skill's `reference/config-profile.md`.